To have Claude Opus 5.6 use tools hosted at a remote MCP endpoint such as `https://example/sse` from Python, add three things to a message request: the beta flag in `betas`, the endpoint in `mcp_servers`, and an `mcp_toolset` in `tools`. The method must come from the beta namespace of the client.

```python
client.beta.messages.create(
    model="claude-opus-5-6",
    max_tokens=1024,
    messages=[...],
    mcp_servers=[{"type": "url", "url": "https://example/sse", "name": "example-mcp"}],
    tools=[{"type": "mcp_toolset", "mcp_server_name": "example-mcp"}],
    betas=["mcp-client-2025-11-20"],
)
```

This request shape is the Claude API's MCP connector, with which Anthropic connects to the server on your behalf.